**Q: I've got a PNG on disk and want Claude to describe it through the Claude Agent SDK. Where does the file go in the message?**

It goes in the message's `content`, as base64 data, using streaming input (the mode that keeps a session open for several messages). Make `content` an array with a text block and an image block. Inside a TypeScript prompt generator:

```typescript
const image = await readFile("diagram.png");
yield {
  type: "user",
  message: {
    role: "user",
    content: [
      { type: "text", text: "Describe this image in one sentence." },
      {
        type: "image",
        source: {
          type: "base64",
          media_type: "image/png",
          data: image.toString("base64"),
        },
      },
    ],
  },
  parent_tool_use_id: null,
};
```

Here `readFile` comes from `node:fs/promises`. Python uses the same two blocks as dicts, yielded from an async generator that you pass to `client.query()` on a `ClaudeSDKClient`. To produce the `data` value in Python, call `base64.b64encode(Path("diagram.png").read_bytes()).decode()`.